**The label "Caller: model (direct)"**

"Caller: model (direct)" is the label that the response visualizer prints on a tool call that the model invoked itself. The visualizer is a Python helper for displaying Claude API messages in the Claude Cookbook tutorial on Programmatic Tool Calling (PTC), published November 24, 2025. In the tutorial's regular tool calling run with `claude-sonnet-4-6`, every tool call has this label, including the eight `get_expenses` requests and the six `get_custom_budget` requests made against the mock expense API.